An operations engineer has worked out exactly who may reach his team's Telegram bot, and he wants those rules fixed for as long as the server runs, even if the file on disk changes later.

The Telegram plugin for Claude Code normally re-reads `~/.claude/channels/telegram/access.json` on every inbound message. To stop that, he sets:

```
TELEGRAM_ACCESS_MODE=static
```

Static mode pins the access config to whatever was on disk when the server booted. There is one consequence to plan for. Pairing, the default flow in which an unknown sender receives a 6-character code for the owner to approve, is unavailable in static mode, because it needs to write to the config at runtime. The engineer should have the right user IDs in the file before the server starts.